Priya, a sales development rep, wonders how Claude could tie talking points to her product when she never told it what her employer sells.

The call-prep skill in the Common Room plugin for Claude handles this through "company context", which it defines as what the user's company sells and who it sells to (its ICP). Claude loads that context only when a step uses it, meaning fit, ICP or positioning. Plain lookups do not load it.

The skill looks for the context in a fixed order. It first reads `Me.company`, which gives the company's name, domains and a summary. If that is empty, it looks the company up as an Organization, and then searches the web. Only if neither helps does Claude ask Priya, and it asks once per session.